Wedding planners using a venue-scouting tool ask it to assess six locations. The tool's single Claude API agent investigates them in turn, so the report arrives after all six investigations have added up.

The assessments don't depend on each other, which makes them a fit for subagents. A subagent is a separate request with its own context that handles one piece of the task and returns only its finding. When the six run concurrently, the task waits for the slowest piece rather than the sum.

The speedup can cost money, since each subagent reads its own context. If the product has a cost limit per report, that limit applies to the whole configuration: the main agent and every subagent counted together. The developer should total the spend across all of those requests before adopting the design.